A retired schoolteacher has no wish to involve a Google account when she uses Claude to draft letters for her allotment society. She has an ordinary email address and wants to log in with that.

The "Continue with email" option on the Claude login screen is made for her case, and it is offered on the web at claude.ai, in the desktop app and in the mobile apps. She types her address into the email field and clicks "Continue with email." Claude then sends her a message containing a login link. She can pick it out in her inbox by its subject line, which reads "Secure link to log in to Claude.ai".